Programmatic access and manual provisioning are the two install modes of Anthropic's Helm chart for MCP tunnels, a Claude Platform research preview. In programmatic access, the recommended mode, a setup component authenticates through Workload Identity Federation, fetches the tunnel token, generates a CA and server certificate, and registers the CA with Anthropic. Manual provisioning is for operators who would rather not set up Workload Identity Federation; they provide the tunnel token and certificates as Kubernetes Secrets. One key in `values.yaml` selects manual mode:

```yaml
setup:
  enabled: false
```